Having read a Python colleague's agent script, a frontend developer searches for message classes to compare against in her Node service and is unsure how to tell a tool call from plain text.

In the TypeScript Claude Agent SDK, package `@anthropic-ai/claude-agent-sdk`, she compares the `type` string field. Inside a `for await` loop over `query()`, `message.type === "assistant"` identifies Claude's output and `message.type === "result"` identifies the end of the loop. Content blocks follow the same pattern: `"text"` blocks expose `block.text`, and `"tool_use"` blocks expose `block.name`.

```typescript
import { query } from "@anthropic-ai/claude-agent-sdk";

for await (const message of query({ prompt: "Summarize this project" })) {
  if (message.type === "assistant") {
    for (const block of message.message.content) {
      if (block.type === "text") {
        console.log(`Claude: ${block.text}`);
      } else if (block.type === "tool_use") {
        console.log(`Tool call: ${block.name}`);
      }
    }
  }
  if (message.type === "result") {
    console.log(`Finished: ${message.subtype}`);
  }
}
```

The blocks sit under `message.message.content`.